**Where to look up Zoom role, survey, barrier and data request endpoints**

Eight role operations, five data request operations, five Information Barrier operations and four survey operations make up the smaller part of the Zoom Accounts API inventory. Their tags are called Roles, Data Requests, Information Barriers and Survey Management, and they sit beside the larger Accounts and Dashboards tags. All are called under `https://api.zoom.us/v2`. The file that lists them is `accounts.md`, the Accounts reference in the rest-api skill of the Zoom plugin, which Anthropic's knowledge-work-plugins repository keeps under `partner-built/zoom-plugin`.